Darnell just gave his sales team's Slack channel access to the customer database. He returned to the morning's conversation, asked Claude again to pull the renewal numbers, and nothing seemed different.

In Claude Tag, the link to an outside service is called a connector, and an existing thread isn't told about a connector added after that thread started. The connector does work there if the request names the service. Darnell therefore has two ways to test: start a new thread, or stay in the old one and ask Claude to use the database by name.

To confirm the change took effect, he posts this in a new thread in the channel:

```
@Claude what can you access from this channel?
```

If the fix worked, Claude's answer lists the service.